A reliability engineer studying an August breakdown narrows the joined data to recent weeks but still needs the June repair on that machine. The Claude for Manufacturing plugin's `data-consolidate` skill keeps it as reference history: `purchase_orders` and their receipts, `maintenance_work_orders`, `ncrs` (nonconformance records) and `lots`. These are kept for a lookback before the window start, using the Plant context's lookback if one is set, otherwise 180 days, stated as a default, not plant-set. They are labelled as history in the report and never counted in the window's totals. A record is never put in Class 7, the out-of-window label, because narrowing removed the history that explains it. An earlier material receipt is how a heat is traced to the work orders it fed, and an earlier repair is how a later breakdown is read.